**Whether a Claude project tag key takes free text or a fixed list is decided once at creation, isn't it?**

It isn't fixed. An organization owner can switch a tag key between **Predefined values only** and **Any value** in claude.ai at any time. Code that uses the Admin API's project tags beta should therefore not store `allow_any_value` between runs, because a saved copy can be out of date by the next one.

Switching to any value doesn't delete the key's list of values. The key keeps it, though the API no longer returns that list. Values that are archived on the list also stay refused, so "Any value" doesn't bring an archived value back into use.